**Troubleshooting: four times the MCP tunnel chart seems to ignore you**

Each case below concerns Anthropic's Helm chart for MCP tunnels on Claude Platform (research preview).

**The proxy's listen address or certificate path did not change.** The chart always sets `listen_addr`, `tls.cert_file` and `tls.key_file` itself, so entering them under `gateway.config` has no effect. Other `gateway.config.*` fields do reach the proxy configuration file; `log_level`, `upstream.tls` and `upstream.allowed_ips` are the usual ones to adjust.

**A deleted route survived the upgrade.** Look for `--reuse-values` in the command. Helm's deep merge can silently fail to drop removed routes. Maintain a full `values.yaml` and supply it with `-f values.yaml`.

**`tunnel.tokenVersion` went up, but the token was not rotated.** With programmatic access (Workload Identity Federation), rotation needs the setup component, which re-runs on an upgrade only when forced:

```bash
helm upgrade mcp-tunnel \
  oci://us-docker.pkg.dev/anthropic-public-registry/charts/mcp-tunnel \
  --version 2.1.0 \
  -n mcp-tunnel \
  -f values.yaml \
  --set setup.force=true
```

**The renewal job ran and the server certificate is the same.** This is normally expected. With programmatic access, a CronJob named after the Helm `fullname` plus `-cert-renew` executes `setup renew-cert` on the schedule in `serverCert.cronSchedule`, which defaults to `0 0 * * *` UTC (daily). The job does nothing until expiry is within `serverCert.renewBefore`, 30 days by default. Compare the expiry date with that window. Monitoring expiry and confirming that a renewal completed remain your responsibility. A release without programmatic access has no such CronJob.